**Q: What did Shopify do with Claude Opus 4.6 before launch, and did anything surprise the engineers?**

Shopify's engineers fed Claude Opus 4.6 into iterative planning loops they had already built around Claude, according to Anthropic's February 9, 2026 article on early access. Staff Engineer Paulo Arruda described one surprise. He asked the model to move something from one page into another menu item and specified no details. Claude Opus 4.6 made the move, he said, and also created many details he didn't know he wanted until he saw them. "It anticipated my next ask and just did it," Arruda said. He added that he found himself telling the AI "You're absolutely right," reversing the earlier pattern.